While cataloguing a radio station's record archive, an agent on the Claude API collects long metadata lookups. The developer has a loop that strips older lookups out of the message array before each request, and is moving to a model that runs the preserved-thinking check.

That check compares the conversation as the client sent it. Stripping content in the developer's own code changes what is sent, so it counts as an edit to earlier turns and invalidates the later thinking blocks. The same trim performed by the server does not count as an edit.

On these models the safe route is to send the history unmodified and let the platform reduce it, through context editing (clearing old tool uses or thinking) or compaction (summarize and continue). Anthropic's Preserved thinking page says which models run the check. Context editing still rewrites the cache, so clears should stay large and infrequent.